Three conditions decide what happens after a subpoena has been triaged in the litigation-legal plugin of Anthropic's claude-for-legal repository. A missing legal hold leads to `/legal-hold --issue`. Materiality high enough to warrant it leads to `/matter-intake`. A party subpoena arising in a matter that already exists leads to `/matter-briefing [slug]`. These hand-offs form the eighth and last of the numbered steps in the subpoena-triage skill's instructions.